# Code review: computer toolset and memory tool in a Messages API request

A pull request adds two entries to the `tools` array of a Claude Messages API call:

```json
[
  {
    "type": "computer_toolset_20260801",
    "name": "computer",
    "display_number": 1,
    "enable_zoom": false
  },
  { "type": "memory_20250818" }
]
```

**Comment 1: remove `name` from the first entry.** The computer toolset is one `tools` entry that declares the computer tool family, and it carries no `name`. The model is served the family's tool, and any members (the individual operations in the family) that were disabled through `configs` are removed from its schema.

**Comment 2: drop `display_number` and `enable_zoom`.** These are single-tool options, and a toolset entry does not have them. `computer_toolset_20260801` carries exactly three fields: `type`, `configs` and `cache_control`.

**Comment 3: move the zoom setting into `configs`.** The intent here is to turn zoom off. All members of the computer toolset start out enabled, zoom among them, so deleting `enable_zoom` alone would leave zoom available. The control for it is `configs.zoom.enabled`.

**Comment 4: add `name` to the second entry.** The memory tool is an individual tool and not a toolset. It is declared with type `memory_20250818` and the name `memory`. That name is what the model calls the tool by, and it is what appears in `tool_use` blocks, the response blocks that represent the model's use of a tool.

Suggested replacement:

```json
[
  {
    "type": "computer_toolset_20260801",
    "configs": { "zoom": { "enabled": false } }
  },
  { "type": "memory_20250818", "name": "memory" }
]
```